A Claude Code user with the TRES Finance plugin might type "Check my wallets against DeBank", "Validate my balances" or "Are my TRES balances correct?". Requests of this kind, along with any request to verify, cross-check or audit TRES balances against on-chain data or DeBank, or to see discrepancies, are the intended triggers for one skill in the plugin. That skill is `tres-asset-balance-validation`.